**Appending, finding and drawing a mod's own rows**

A Claude Code mod, the extension code in a plugin, can label the rows it adds to a session, attach data, fetch them later and have them drawn. Content is optional once a row is named. If no mod handles the `ui.render` that the terminal raises at that name, a single dim line of the row's text appears. The fields are `name` and `data` on `$.session.append`, retrieved with `$.session.messages({ name })`, all from version 2.1.333 of November 30, 2026.